Suppose an agent built with the TypeScript Agent SDK needs a web search tool that accepts a query string, changes nothing in its environment and answers with text. The input is described with Zod as `{ query: z.string() }`, the behavior with `readOnlyHint: true` and `openWorldHint: true`, and the result as an object with a `content` array. These pieces, after a name and a description, are the arguments to `tool()`.

```typescript
import { tool } from "@anthropic-ai/claude-agent-sdk";
import { z } from "zod";

const searchTool = tool(
  "search",
  "Search the web",
  { query: z.string() },
  async ({ query }) => {
    return { content: [{ type: "text", text: `Results for: ${query}` }] };
  },
  { annotations: { readOnlyHint: true, openWorldHint: true } }
);
```